# Design note: subagents and self-hosted runners in Claude Code 2.1.349

**Context.** A team runs Claude Code sessions on a self-hosted runner, and its repository defines custom agents. Those sessions start subagents, which are helper agents working inside a session and which can be nested. Version 2.1.349, dated December 16, 2026, affected this design in four places.

**Agent names (breaking).** On the self-hosted runner, sessions without workspace trust began ignoring any repository agent that shared its name with a built-in agent, such as `Explore`. The tool and turn limits defined for that agent were ignored along with it. *Decision:* rename every repository agent whose name matches a built-in one.

**Idle release.** The runner flag `--release-idle-session-min` was extended to also release a session that sat at a nested subagent's permission prompt. *Decision:* add a `post-session` hook that saves uncommitted changes.

**Concurrency.** The default cap on subagents running simultaneously in one session went from 20 to 64. With 4 GB of memory or less, the new default was 32. *Decision:* keep the earlier ceiling until the hosts have been measured under the higher load, by setting the limit explicitly:

```bash
export CLAUDE_CODE_MAX_CONCURRENT_SUBAGENTS=20
```

**Blocked commands in auto mode.** Auto mode is a permission mode whose safety check can block a command. The release improved it to also ask you about a command it had blocked inside a subagent, with the question coming once that subagent had finished. This improvement was stated for sessions connected to Anthropic directly. *Decision:* count on this follow-up question only for sessions that have a direct connection.